A consultant's newsletter always begins with a flat sentence about what the issue contains, and he wants a first line that holds attention.

Opening lines of this kind are called hooks, and the `content-creation` skill in Anthropic's marketing plugin (knowledge-work-plugins on GitHub) lists six hook formulas: a surprising statistic, a contrarian statement, a question, a scenario, a bold claim and a story opening. Each has a sample sentence. The contrarian sample is "The best marketing campaigns start with saying no to most channels." The question sample is "When was the last time a marketing email actually changed what you bought?" The story sample is "Last quarter, our team was spending 20 hours a week on reporting. Here is what we did about it."

The consultant can draft one opening in each of the six forms, using his own subject matter, and keep the one that fits the issue.